On the wire, a Model Context Protocol server written with FastMCP 3.x in Python speaks the same protocol as one written with the official TypeScript SDK. Because the two frameworks are identical at that level, a developer who arrives with a chosen language or stack should be allowed to keep it, even though TypeScript is otherwise the default. That guidance to Claude appears in Phase 4 of Anthropic's `build-mcp-server` skill.